Developers keep asking Olu, who administers his company's Claude organization, why they can't start the cloud bug review that people at other companies use. Their versions are current and they are signed in properly, so Olu turns to the organization's own settings.

The feature is ultrareview (`/code-review ultra`), a Claude Code research preview. It can't run when the organization:

- has enabled Zero Data Retention,
- has the HIPAA configuration applied to Claude Code and Cowork, or
- uses customer-managed encryption keys (CMEK).

One more setting blocks it: Claude Code refuses to start ultrareview while the organization has **Allow self-hosted environments** turned on.

Any one of these four is enough to stop the review. If Olu finds one that applies, he can tell the developers to run `/code-review`, which reviews their changes locally.